**`planFilePath` in an `ExitPlanMode` call**

`planFilePath` is a field that can appear in the input of an `ExitPlanMode` call. It matters to Claude Agent SDK hooks, the callbacks that run your code on agent events, when they need to change the plan. If the call's input has a `planFilePath` field, the way to change the plan is to write that file.